The month-end-prep skill in Anthropic's small-business plugin checks the bank feed for unmatched processor payouts before matching by CSV, and it says this check applies to any ledger carrying a bank feed with a reconciled state. That is the usual case in Xero, and it covers QuickBooks bank-feed lines when the connector exposes them. According to the skill, MYOB holds no bank side, and Zoho Books exposes balances but no bank-transaction list, so closes on those two ledgers go straight to the CSV match.